Thinking off, on the Claude models that accept the setting, removes the thinking tokens and so usually shortens a Claude API task. No other latency lever trades capability as steeply: it can cost a large share of quality. The time saved is not certain either, since some models move their reasoning into the visible reply. Measure output tokens along with seconds and quality when testing it.